Small shop owners draft newsletters with an app in which Claude fills a `save_draft` tool with the whole email body and a second tool with a short subject line. The preview stays blank while the long body is generated, and the developer has searched in vain for a request-wide switch to fix it.

By default, the Claude Messages API buffers each key and value of a tool's `input` until it is complete, then sends it as chunked partial JSON in `input_json_delta` events. A long value therefore means a gap in the stream.

Fine-grained streaming of tool parameter values addresses this. The setting is named `eager_input_streaming`, and it is enabled on individual tools. The developer can turn it on for `save_draft`, whose long body benefits from it, and leave the subject-line tool as it is.